# Worked example: collecting event details with MCP form mode elicitation

A Model Context Protocol (MCP) server is handling a client request to schedule an event and finds that details are missing. The 2026-07-28 specification says it MAY ask the user mid-request by sending an `InputRequiredResult` that contains an `elicitation/create` request. This one is delivered inside `InputRequiredResult.inputRequests`:

```json
{
  "method": "elicitation/create",
  "params": {
    "mode": "form",
    "message": "Please provide the event details",
    "requestedSchema": {
      "type": "object",
      "properties": {
        "name": { "type": "string", "minLength": 3, "maxLength": 50 },
        "startsAt": { "type": "string", "format": "date-time" },
        "seats": { "type": "integer", "minimum": 0, "maximum": 100 },
        "reminder": { "type": "boolean", "title": "Send reminder", "default": false },
        "label": { "type": "string", "enum": ["Red", "Green", "Blue"] }
      },
      "required": ["name", "startsAt"]
    }
  }
}
```

The request states `mode: "form"`, though omitting `mode` would also be valid for a form. The `requestedSchema` is required and defines the expected response in a restricted subset of JSON Schema. From it a client can build the form, validate entries before sending and offer guidance.

Each property shows one allowed type. The string `name` has length limits, and `startsAt` uses `date-time`, one of four supported formats alongside `email`, `uri` and `date`. `seats` is an `"integer"`; `"number"` is the other numeric type, and both take `minimum`, `maximum` and `default`. `reminder` is a boolean with a title and default.

`label` is a single-select enum without titles, a string with an `enum` list. To pair stored values with display titles, the server would replace `enum` with `"oneOf": [{ "const": "#FF0000", "title": "Red" }]` and further entries. The client returns the answer inside `inputResponses` on the retried request.